**Q: Reviewing a pull request that appends `--max-concurrent-calls 3` and `--max-idle 300s` to our poller command. The poller starts sandboxes through a script. Fine to approve?**

Ask for a change, because those flags would do nothing there. In self-hosted Claude Managed Agents (beta), `ant beta:worker poll` ignores both `--max-idle` (how long to wait on an idle session) and `--max-concurrent-calls` (how many of a session's tool calls run at the same time) whenever it has an `--on-work` script. They belong on the `ant beta:worker run` command that the script launches.

```bash
# Poller
ant beta:worker poll --on-work ./start-sandbox.sh

# Command started by the script
ant beta:worker run --max-idle 300s --max-concurrent-calls 3
```

Until they move, your values aren't applied. The defaults are `60s` and `1`.